**My agent uses tools. Can I split its history anywhere when compacting older turns on the Claude API?**

Not anywhere. In keep-tail compaction (beta, header `compact-2026-09-04`), you cut the history into older messages to summarize and recent messages to keep verbatim. That cut has to fall at a point where no tool call is still open. A tool call and its result belong together: both in the older part, or both in the kept part.

The API enforces this on the compaction request. When the messages you submit finish with an `assistant` turn whose tool call has no result yet, the request is rejected. Before slicing an agent's history, look at the last message of the older part. If it holds an unanswered tool call, shift the cut until the call and its result share a side.